Whether you can keep working in a Claude Code session while editing a memory file like CLAUDE.md comes down to your editor. With Vim or another terminal editor, the terminal belongs to the editor until you quit. With VS Code or another GUI editor, the file gets its own window and the session remains available. This difference shows up when you select a file from the list in the `/memory` command.